An agricultural cooperative keeps a weather-data Claude Tag Bundle, a package of plugins and domains for Claude, attached to several growers' channels. The developer wants it to stay there even if a well-meaning manager starts tidying up.

Claude Tag read-only mode covers this, provided the Bundle is neither the on-call Bundle nor a channel's own Bundle. For such a Bundle, manually attaching or detaching it on a channel, group direct message, or workspace is refused. Deleting it is refused as long as it's attached to one of those. Attachments anywhere else remain open, so the manager could still attach it to, or detach it from, the Slack defaults. That allowed change can affect what Claude can use in a channel. The Claude Tag API is in beta and open only to Claude Enterprise organizations.